**More than 25,000 pneumonia cases in one month**

More than 25,000 pneumonia cases in a single month marked a February 2026 spike in respiratory infections, which was traced to harmattan winds that were unusually warm and dusty and came before the usual seasonal peaks. The spike was caught by analyzing trends over multiple months, something that had been impossible when data was reviewed month by month. Anthropic's customer story credits the discovery to the International Rescue Committee's Burkina Faso team, which was working with its Claude-built health dashboard.